**`winner_strengths` and `loser_weaknesses` in skill-creator**

`winner_strengths` and `loser_weaknesses` are two keys in `analysis.json`, the post-hoc analyzer's output in the skill-creator plugin (anthropics/claude-plugins-official). Each is a list of strings. The first describes what the winning skill did well, and the second describes where the losing skill fell short. The schema's sample entries credit clear steps and a validation script, and they fault a vague instruction and a missing script:

```json
"winner_strengths": [
  "Clear step-by-step instructions for handling multi-page documents",
  "Included validation script that caught formatting errors"
],
"loser_weaknesses": [
  "Vague instruction 'process the document appropriately' led to inconsistent behavior",
  "No script for validation, agent had to improvise"
]
```